Before approving a new Claude plugin for the analytics group, a systems administrator at a university wants an inventory of the tools it exposes, with exact names for his internal records.

The marketplace listing for Prophecy DataGPT, Prophecy's plugin for governed data work in Claude, names its tools, and each begins with `prophecy_`. They include:

- `prophecy_ai`
- `prophecy_ai_wait`
- `prophecy_add_connection`
- `prophecy_attach_fabric`
- `prophecy_analyze_excel`
- `prophecy_audit_chart`
- `prophecy_branches`
- `prophecy_create_project`
- `prophecy_create_pipeline`
- `prophecy_create_tables_from_gem`

Four more carry "analysis" in their names:

- `prophecy_analysis`
- `prophecy_analysis_sources`
- `prophecy_create_analysis`
- `prophecy_delete_analysis`

He can copy these fourteen identifiers into his inventory as written. To finish the record he also needs the plugin's ten databox tools, whose names start with `prophecy_databox`.